A free Verification Portal account lets a company that has no Anthropic organization link a cloud account. The company creates the account in the portal, at https://portal.anthropic.com, and selects **Company or organization**. From there it can go on to identify an AWS account, a Google Cloud project, or an Azure subscription, grant verification access in that cloud, and verify the link.